**MCP Connector (beta) in the Anthropic Go SDK**

The MCP Connector lets a Claude API request name an MCP server and use its tools. It is in beta, so Go code calls `client.Beta.Messages.New` with `anthropic.BetaMessageNewParams` and lists `anthropic.AnthropicBetaMCPClient2025_11_20` in `Betas`.

```go
response, err := client.Beta.Messages.New(ctx, anthropic.BetaMessageNewParams{
    Model:     "claude-opus-5-6",
    MaxTokens: 16000,
    Betas:     []anthropic.AnthropicBeta{anthropic.AnthropicBetaMCPClient2025_11_20},
    MCPServers: []anthropic.BetaRequestMCPServerURLDefinitionParam{
        {URL: "https://mcp.example.com/mcp", Name: "my-server"},
    },
    Tools: []anthropic.BetaToolUnionParam{
        {OfMCPToolset: &anthropic.BetaMCPToolsetParam{MCPServerName: "my-server"}},
    },
    Messages: []anthropic.BetaMessageParam{
        anthropic.NewBetaUserMessage(anthropic.NewBetaTextBlock("List my open tickets")),
    },
})
```